Everything looks right in a pilot of a warehouse shift-scheduling assistant: the header is present, the customer is named, and yet each attempt to charge a warehouse operator comes back as `403 permission_error` without an error code. The developer learns that the company's own Claude usage isn't billed to it directly by Anthropic.

That arrangement is the cause. Linked billing, a beta feature of the Claude API on Claude Platform, has Anthropic bill a customer's Claude organization on the app developer's behalf. Anthropic can do so only when it bills the developer's organization directly. The problem sits on the developer's side, so asking the warehouse operator to change something isn't the remedy.

The fix is to bill customers from an organization that pays Anthropic directly.